Greta looks after the phone hardware for a chain of veterinary clinics. She wants to script the rules in Zoom Phone that govern firmware updates, creating and editing them from code, and she has to tell the app's owner which permissions to add.

The Firmware Update Rules group in the granular OAuth scopes reference of the Zoom plugin for Claude lists them. Each scope, the OAuth permission string for an endpoint, comes in `:admin` or `:master` form. To list rules she needs `phone:read:list_firmware_update_rules`, and to get rule information she needs `phone:read:firmware_update_rule`. Adding a rule takes `phone:write:firmware_update_rule`, updating one takes `phone:update:firmware_update_rule`, and deleting one takes `phone:delete:firmware_update_rule`.

The full set in `:master` form reads:

```
phone:read:list_firmware_update_rules:master
phone:read:firmware_update_rule:master
phone:write:firmware_update_rule:master
phone:update:firmware_update_rule:master
phone:delete:firmware_update_rule:master
```